**Q: I'm writing a dispatcher for tool calls and ran into `BetaToolsetToolUseBlock`. What kinds of blocks can that be?**

There are three. `BetaToolsetToolUseBlock` in the Claude beta Messages API is a union of `BetaBrowserToolUseBlock`, `BetaComputerToolUseBlock` and `BetaToolUseBlock`. The first two are unions themselves. `BetaBrowserToolUseBlock` covers browser toolset calls, with members such as `BetaBrowserNavigateToolUseBlock`, `BetaBrowserListTabsToolUseBlock` and `BetaBrowserNewTabToolUseBlock`. `BetaComputerToolUseBlock` covers computer toolset calls, with members such as `BetaComputerKeyToolUseBlock` and `BetaComputerScreenshotToolUseBlock`. The third, `BetaToolUseBlock`, is the general form: its `name` is a string of at least 1 character and its `input` is a map.